**Q: I assumed Claude Code always waits for server-managed settings before letting anyone start a session. We never touched `forceRemoteSettingsRefresh`, so are we covered by default?**

Not in general. The managed setting `forceRemoteSettingsRefresh` defaults to `false`, and while it is unset or `false`, developers might start a Claude Code session before the fetch of server-managed settings succeeds.

A Cloud gateway session is the exception. It waits even when the key is left unset, and it exits if the gateway can't be reached.

For other sessions that fetch server-managed settings, set `forceRemoteSettingsRefresh` to `true` in managed settings. CLI startup then blocks until a fresh fetch completes, and Claude Code exits if the fetch fails.